Sign-in works for a vinyl record store's catalog bot: it trades its identity provider's JWT and receives a token starting with `sk-ant-oat01-`. A newly added request to another Claude API endpoint returns 403, and the developer begins rechecking issuer URLs and signing keys.

Those settings passed already, since the Workload Identity Federation exchange at `POST /v1/oauth/token` succeeded. A successful exchange does not guarantee access to every endpoint. The minted token carries an OAuth scope granted by the matched federation rule, and a request returns 403 when that scope does not grant access to the endpoint being called.

The setting to check is the rule's `oauth_scope`. The exchange response also includes a `scope` field with the scope that the rule granted, so the developer can see what the bot's token received.